**Comparison: `user:write` and `user:write:admin` in Zoom's classic OAuth scopes**

Zoom's classic OAuth scopes, the named permissions an app requests, include a pair of user write scopes. The Zoom plugin in anthropics/knowledge-work-plugins records both in its reference file `classic-scopes.md`, and they compare as follows.

| | `user:write` | `user:write:admin` |
|---|---|---|
| Description | "View and manage your user information" | "View users information and manage users" |
| APIs listed | 31 | the same 31 |

Because the lists match, one inventory serves both scopes. The table below groups the calls that change data.

| Area | APIs in both scopes |
|---|---|
| User records | Create users, Update a user, Delete a user, Update user status |
| Settings and features | Update user settings, Bulk update features for users |
| Email, password and SSO | Update a user's email, Update a user's password, Revoke a user's SSO token |
| Presence | Update a user's presence status |
| Assistants | Add assistants, Delete a user assistant, Delete user assistants |
| Schedulers | Delete a scheduler, Delete user schedulers |
| Profile picture | Upload a user's profile picture, Delete a user's profile picture |
| Virtual Background | Upload Virtual Background files, Delete Virtual Background files |

Even calls such as Create users, Delete a user, Update a user's password and Revoke a user's SSO token are listed under plain `user:write` as well as under the admin scope.

The read scopes follow the same pattern. `user:read` ("View your user information") and `user:read:admin` ("View all user information") share one set of 15 APIs, which includes Get a user, List users, Get user settings, Get a user presence status and Get a user's token.